An animation studio's developer wants each Claude setting on an internal Slack page to link to the channel or workspace that set it. Her first version expects every origin to be one object with one generic ID field, and it breaks.

The data comes from the `sources` object of a channel in the Claude Tag API (beta, Claude Enterprise organizations only). The ID field depends on the type, and one entry has a different shape:

```json
{
  "enabled": {
    "type": "slack_workspace",
    "slack_workspace_id": "slws_011CZkZnWa7xPc3uJfZe5LgT"
  },
  "instructions": [{ "type": "slack_default" }],
  "model": {
    "type": "slack_channel",
    "slack_channel_id": "slch_011CZkZmRt4vNq8sHbYw2KdX"
  }
}
```

For type `slack_workspace` she reads `slack_workspace_id`, and for type `slack_channel` she reads `slack_channel_id`. The `instructions` entry is an array, since Claude Tag joins instruction text from every level, so her code must loop over it. The type `slack_default` refers to the organization-wide values set in claude.ai.